**Finding Python type errors without running the code**

Catching type errors in Python does not require executing the program when the analysis is static. A Claude Code plugin offers that kind of analysis, and it also detects and reports type errors in real time, supplies code diagnostics and quality feedback, and infers types where the code has no annotations. These four capabilities are the key features that the Claude marketplace lists for Pyright LSP, the plugin based on Microsoft's Pyright checker.